A budget analyst signs in at the agency's identity provider without any problem, but Claude for Government then shows him a page titled **Almost there**: "You signed in successfully, but you haven't been added to an organization yet." He asks the help desk whether his account is broken.

The sign-in at the identity provider worked. The page means that no routing rule matched him, or that the matching rule points to a deactivated organization. Routing rules are the instructions that place a person in an organization, and Claude for Government has no default organization for a new person whom no rule matches.

A tenant administrator resolves it on the Identity and access page by finding the analyst under **Rejected sign-ins**, the list of people turned away, and adding a rule that covers him.